A podcast network's developer has defined an agent for producing show notes from episode transcripts and has configured a cloud sandbox for it. Nothing is happening yet, and she wonders which piece represents "work on episode 212 now."

In Claude Managed Agents (beta), that piece is the session: a running agent instance within an environment, performing a specific task and generating outputs. The two things she already made are configuration. The agent defines the model, system prompt, tools, MCP servers and skills, and the environment says where sessions run.

To process the episode, she launches a session that references her agent and her environment configuration, then sends the request as a user message event. For episode 213 she can start another session using the same agent ID, since an agent is created once and referenced across sessions.